**Healthy** on the Cloud environments page can appear while no Claude Code self-hosted runner is picking up work. Some startup steps, such as `--configure-git` and the Anthropic git proxy's credential setup, run after the runner registers with the environment. If one fails, the environment can go on listing that runner for a few minutes after its process has exited. When sessions stay queued in an environment that looks healthy, check whether your supervisor is restarting the runner. Self-hosted environments are in public beta on Team and Enterprise plans.